Prompt caching reads are priced as a share of a Claude model's base input price, and the share depends on the model.

| Models | Read price as share of base input |
| :--- | :--- |
| Claude Fable 5.2, Claude Mythos 5.2, Claude Fable 5.1, Claude Mythos 5.1 | 2.5% |
| Claude Opus 5.6, Claude Opus 5.5, Claude Sonnet 5.6, Claude Sonnet 5.5 | 5% |
| Other models (default) | 10% |

On Claude Sonnet 5.5, 5% of the $2 input price gives $0.10 per million tokens.